**Q: I'm new to this. I want a helper for my customers that doesn't forget what each person likes between conversations. What does launch-your-agent recommend?**

The closest match is "Assistant that remembers your users," one of the Claude Managed Agents archetypes in the examples bank of Anthropic's launch-your-agent skill. It is a customer-facing helper whose memory store accumulates each user's preferences across sessions. The pattern comes from the `CMA_remember_user_preferences` cookbook, which teaches memory stores through customer preference learning and recall.

Once the first version works, the bank names two next directions. One is to give each end user one memory store plus one vault, a vault being where credentials are kept. The other is to use Dreams to consolidate.